An administrator at a design agency is asked by the operations director which staff members were active in the organization on one particular day. Totals for the whole organization will not do, because the director wants the activity broken out person by person.

The List User Activity endpoint in Anthropic's beta organization analytics API answers this question. It returns per-user activity for a given day, and the administrator calls it with a GET request:

```
GET /v1/organizations/analytics/users
```

The results use cursor-based pagination, meaning that they arrive in pages and a cursor marks the position from which the next page continues. To see every person's activity for that day, the administrator's script follows the cursor from one page to the next instead of assuming that the first response holds all users.